**A request that ends with no answer while thinking is enabled**

If a Claude API request with thinking turned on stops before producing any reply text, one possible cause is a response cap that was sized for the text alone. Thinking tokens and tool calls are charged to the same per-response limit as the answer, so they can exhaust it first. That limit is `max_tokens`. When choosing its value for requests that use thinking, leave room for the thinking, the tool calls and the text together.